Restricting the power of a Google Cloud access token created by Claude Code's self-hosted Agent Proxy is a job for the roles granted to the proxy's Google Cloud identity. Restricting which scopes a request can ask for is a separate control: the `scopes` field of the secrets file entry that sets `identity: gcp_access_token`, written for example as `scopes: [https://www.googleapis.com/auth/cloud-platform]`. Don't treat that list as the limit on a token's abilities.